# Design note: a multi-pane viewer for a multiagent session

**Goal.** Show live text for the primary agent and each subagent of a Claude Managed Agents session (beta, header `managed-agents-2026-04-01`), one pane apiece, using the Python SDK.

**One connection per pane.** The session-level stream supplies previews for the primary thread only. Each subagent pane therefore needs that subagent's thread stream, opened with its own `event_deltas` opt-in. Thread URLs end in `/threads/{thread_id}/stream`.

**One handler, reused.** The preview events are `event_start`, which announces an upcoming message's `id`, and `event_delta`, which carries a text fragment. Their shape is identical on thread and session-level streams. The accumulate-and-reconcile pattern, in which fragments build a temporary preview that the buffered message later replaces, needs no thread-specific variant.

**One accumulator per connection.** Each pane owns its state. The Python helper `accumulate_managed_agents_event` handles content-block `index` tracking and returns an `agent.message` snapshot, while the application holds the snapshots by event ID. A small class keeps the map with its connection:

```python
class Pane:
    def __init__(self):
        self.previews: dict[str, BetaManagedAgentsAgentMessageEvent] = {}

    def on_message(self, event):
        return accumulate_managed_agents_event(
            self.previews.pop(event.id, None), event
        )
```

`on_message` runs for the buffered `agent.message`. Popping the entry closes the preview, and the returned value is the record to display.

**Different stop signals.** The primary pane's loop ends on `session.status_idle`. A subagent pane's loop ends on `session.thread_status_idle`, emitted once that thread finishes its turn and goes idle.